Checking readiness from inside a user's browser involves three parts: media APIs that handle permissions and devices, a renderer path (video tag, WebGL, WebGL2 or WebGPU), and a network probing runtime that combines JS/WASM with a domain endpoint. The component that sits above these three and works through them is the Zoom Probe SDK, whose classes are `Prober` and `Reporter`. This layout is the architecture model given by the probe-sdk skill in Claude's partner-built Zoom plugin.